Instant Website by WeInc lists four starters, which are short prompts a user can say to Claude to begin using the plugin. They are "Make me a website", "Website in seconds", "Put my business online" and "Change my website". The plugin, found in the Claude marketplace, turns a sentence about a business into a live website.